A learner on Claude Academy who needs introductory material will find Claude 101, Getting started with Claude, and Explore what Claude can do for you grouped under the heading "Start here." A learner who wants a framework for working with AI, or an understanding of what large language models can do, will find AI Fluency: Framework and foundations and AI capabilities and limitations under "Build your AI fluency." These two headings together make up the collection called "Claude for personal use."